**Q: Claude's GitHub integration is on every plan, so anyone at our company on the Enterprise plan can link their GitHub account whenever they like, right?**

Not quite. The GitHub integration, which lets Claude read code from a repository added to a chat or a project, is indeed available on every plan, including Free. Team and Enterprise plans add a condition, however: a user can connect a GitHub account to Claude only while GitHub is turned on for the organization. While it is off, your colleagues can't connect their accounts. Someone who manages the organization's settings can turn it on in **Organization settings > Connectors**. With it on, each user connects from https://claude.ai/customize/connectors/integration-github by selecting **Connect** or **Add**, whichever the page shows for GitHub.